**Why a rerun returns yesterday's answer**

An identical subtask prompt brings back the earlier result, with a "[journal] cache hit" line on stderr, whenever Anthropic's Python orchestration mode example for the Claude API is run again. Matching depends only on the exact prompt text, and the saved answer persists until its JSON file is deleted. The opposite surprise is also possible: repeated prompts inside one parallel batch are not deduplicated, since the protection applies between runs. Both behaviors belong to the example's result journal.